An engineer who supports a trading desk keeps an inventory of the tools the traders use. One of them has asked for a market-risk add-on for Claude, and before filling in the inventory row the engineer needs two answers: what the add-on contains, and where its calculations run.

Both appear on the Claude marketplace page for the Pyvar Market Risk plugin. Under "What's included", the page shows one item, labelled as a skill and named `pyvar-market-risk`. Its description begins, "Run pyvar's 71 market-risk functions on the live pyvar.com API". So the functions belong to pyvar, there are 71 of them, and the skill runs them on pyvar's live API (application programming interface) at pyvar.com. The engineer can record the plugin as Pyvar Market Risk, the skill as `pyvar-market-risk`, and the service behind it as the pyvar.com API.